Since a Claude Managed Agents event stream is open-ended, PHP code using the beta SDK must decide for itself when to stop reading. It stops when the session has gone idle for a reason other than needing something from the client, or when the session has been terminated, in which case no further check applies. The first case is `session.status_idle` with a stop reason other than `requires_action`; the second is `session.status_terminated`.

```php
$done = $event->type === 'session.status_terminated'
    || ($event->type === 'session.status_idle' && $event->stopReason->type !== 'requires_action');
if ($done) {
    break;
}
```